Customers of a meal-kit company complain that the support agent types out its replies slowly. Luis, who maintains the agent's infrastructure code, has heard of a quicker mode and wants to understand the setting and its cost.

In the Anthropic Terraform provider's `anthropic_beta_bedrock_agent` resource, a Managed Agents agent on Amazon Bedrock, the inference speed mode appears as the string `model.speed`. It has two available values. "standard" is the default. "fast" gives significantly faster output token generation, and it comes at premium pricing. Not every model supports `fast`, and an invalid pairing of model and speed is rejected at create time. Luis also learns a limit of this resource: `speed` is read-only in its schema, so he can read the value from Terraform but cannot set it in the `model` block, where only `id` and `effort` are written by hand.